**Q: Our target is privately held. I'm guessing S&P Global's Corp Dev tear sheet drops the trading multiples but can still show past deals?**

That's right. For private companies, the Corporate Development (Corp Dev) tear sheet in S&P Global's tear-sheet skill skips trading multiples, the table in Valuation Context that compares a public company with its peers on EV/Revenue, EV/EBITDA, revenue growth and EBITDA margin. Precedent transactions, meaning recent deals involving the company's peers or its sub-sector, are still considered useful, data permitting. If the tools do not return that deal data, Claude is told to note "Precedent transaction data not available from data source" and not to fabricate multiples.